A bike-share coordinator has two years of trip logs in a CSV file and has been pasting columns into a free online chart maker, one month at a time. She wants to see the seasonal pattern and keep a script she can rerun.

Claude's code execution and file creation feature handles this in a chat. It comes with every plan (Free, Pro, Max, Ultra, Team and Enterprise) on the web, Claude Desktop and Claude Mobile. She uploads the CSV, up to 30MB, and describes the analysis she wants. Claude can write a Python script for the analysis and produce the charts as image files such as PNG. It also processes TSV and other data files, and it can build machine learning models if she later wants predictions. Creating files uses more of her plan's usage limit than a normal chat does.